**`processedAt` is `Optional.empty()` on my message to a Managed Agents session. Did it get lost?**

*Java SDK. Oddly, my custom tool results have a value right away.*

The message is queued behind earlier events. In Claude Managed Agents (beta), each event in a session's history has a `processed_at` timestamp (`processedAt` in Java and PHP, `ProcessedAt` in C# and Go), set when the event finishes processing. While an event you sent is still queued, the field is empty: `null` in general, `Optional.empty()` in Java, `None` in Python and Rust, `nil` in Ruby, and `time.Time{}` in Go.

Your tool results belong to the three exceptions. `user.define_outcome`, `user.custom_tool_result`, and `user.tool_result` are processed on receipt and echoed back with the timestamp already populated.